Spara is a plugin listed in the plugins section of the Claude Marketplace, at claude.com/marketplace/plugins/spara. The listing carries the tagline "Build the agents that run your GTM," where GTM stands for go-to-market. An "Add to Claude" option appears on the same page and opens in a new tab. Below the tagline, Spara describes its platform and names the tools that the plugin provides.